When comparing Claude Fable 5 ($10 input and $50 output per million tokens) with Claude Fable 5.2 ($8 and $40), base prices tell only part of the story for a job that uses batching or prompt caching. Batch API requests are 50% off, and cache reads cost 10% of the base input price on Claude Fable 5 but 2.5% on Claude Fable 5.2. Batch discounts and caching rates like these are collected in the complete price list at https://platform.claude.com/docs/en/about-claude/pricing, the Claude Platform Pricing page.